**Claude wants to run your `run_command` tool: which stop reason arrives?**

An agent on the Claude Messages API offers web search, a server tool, together with `run_command`, a tool that the agent's own code executes. When Claude stops in order to call `run_command`, it might seem that the turn is "paused", yet the API never labels that stop `pause_turn`. A stop for a tool that the developer runs always carries the stop reason `tool_use`, even in a request that also defines server tools.